Task 4's input checklist in the initiating-coverage skill (anthropics/financial-services) inspects both the financial model and the valuation. For the Task 2 Excel model, it looks for revenue by product (chart 03), revenue by geography (04), historical and projected financials (02, 10, 11, 12), Bull/Base/Bear scenario analysis (14) and operating metrics (13). For the Task 3 valuation, it looks for a DCF (discounted cash flow) sensitivity matrix (28), DCF calculation details (29), comparable companies data (30, 31) and valuation ranges (32).